**Parsing different compliance activities with common code**

Events as different as a settings change (`parent_organization_settings_updated`), a new default payment method (`payment_method_updated`), a pending share (`pending_share_created`), a phone code request (`phone_code_sent`) and a new agent (`platform_agent_created`) share a set of fields in Anthropic's Compliance API. A parser for `GET /v1/compliance/activities` can read the event kind from `type` and should treat `id`, `created_at`, `organization_id` and `organization_uuid` as optional. It also has to accept several actor kinds, among them `UserActor`, `APIActor` and `UnauthenticatedUserActor`, in the `actor` field.